Nomura Research Institute (NRI) is one of the Japanese launch partners of Anthropic's Claude Partner Network reseller program. In its statement on the launch, NRI said it has valued Claude's safety and performance since 2023, has halved document review time, has boosted development productivity with company-wide Claude Code adoption, and has supported many clients.